A consultant built a menu-costing agent for one bakery client directly on the Claude API. A second bakery wants the same thing but buys its software through a cloud provider, and the consultant is tempted to quote the job as a straight copy.

Claude Managed Agents, Anthropic's pre-built agent harness, is available beyond the Claude API. It is also offered on Amazon Bedrock, Claude Platform on AWS and Claude Models on Google Cloud (Anthropic managed). Its status is beta on all four.

A straight copy is a risky promise, though. On those three platforms, some features and session behavior differ from the Claude API, a session being a running agent instance. Before quoting, the consultant should identify the client's platform and check its specific differences against the features that the costing agent relies on.